**Finance wants to know which Claude Platform on AWS logging adds to our CloudTrail bill. What's the dividing line?**

CloudTrail sorts the operations into Management events and Data events, and the additional charges come with the second class.

Management events are logged by default. They cover workspace, external key, telemetry destination, compliance, vault, webhook, and rate limit increase request operations.

Data events are recorded only after you explicitly configure data event logging, which incurs additional CloudTrail charges. They cover inference, batch, file, skill, model, user profile, and usage and cost report operations, along with Claude Managed Agents operations. Within Managed Agents, vaults and webhooks are the exception: they count as Management events.